After starting Claude Code with `--safe-mode` or `--bare`, or setting `disableAllHooks`, you may find that a feature such as the `/diff` pane is still active. Those switches reach installed mods, and features like that one are built-in mods, the event-handling plugins that come as part of Claude Code. For most of them, the way to switch one off is to run `/plugin` and disable it there, though the `cc-plugin-sec-default` guard can't be disabled by a user.